**One blanket retry doesn't fit every bad reply**

Suppose validation code rejects what Claude returned through the Messages API, perhaps because no permitted answer was found. The right response varies with the cause. A reply that hit the token limit may lack a `text` block entirely and needs a larger `max_tokens` before it is sent again. A request that Claude declined can go to a different model. Remaining cases are either repeated or reported as failures. The field that separates them is `stop_reason`: it holds `max_tokens` in the first case, `refusal` in the second, and some other value in the rest.